**Why would a command named "print-credentials" fix an expired login for my Ruby Claude app, and does it issue a fresh token on every run?**

Renewal is part of what it does, under a specific condition. `ant auth print-credentials --access-token` renews the access token stored by `ant auth login`, and saves the new one, if that token has expired or expires within 2 minutes. This matters for the Anthropic Ruby SDK, which doesn't renew the token itself but reads the new one on its next request.

Because the command outputs the token, redirect its output to keep the token out of your terminal and logs:

```bash
ant auth print-credentials --access-token > /dev/null
```

Watch for a warning that the token couldn't be renewed. In that case, sign in again with `ant auth login`.